**How do I hook an IAM role up to Claude Tag?**

*We've created an IAM role for Claude in our AWS account. Where do I register it, and can anyone on the team do that?*

Only an organization Owner, or an admin with full Claude Tag management permission, can connect it. That person opens the **Federated agent access** page, listed under **Claude Tag** in the admin settings sidebar, goes to **Cloud roles**, and clicks **Connect an AWS role**. In the dialog, the role's ARN goes in the **Role ARN** field, in this form:

```text
arn:aws:iam::123456789012:role/ClaudeTag
```

You don't pick a label for the connection, because it takes the IAM role's name. The example above produces a connection called ClaudeTag. The role must be in the standard AWS partition; roles in AWS GovCloud (US) and AWS China can't be connected.